Cleanup after an `org:admin` session on a Claude Console organization has two parts for anyone with more than one `ant` CLI profile. Start by reactivating whichever profile was active beforehand, for instance with `ant profile activate default`. Next, decide about the stored admin credential, since switching back leaves it on disk. When you don't expect to need it for the next admin session, have its tokens revoked server-side and the credential deleted. For a profile called `admin`, the command is `ant auth logout --profile admin`.